**`toolPolicy` and other controls on a routed Web Fetch**

`toolPolicy` in your MCP server's `managedMcpServers` entry controls Web Fetch once you route the tool through that server with `replacesBuiltinTools` in Claude Desktop on third-party (3P). Setting your fetch tool to `"ask"` makes Web Fetch ask, and `"blocked"` turns Web Fetch off. Several existing controls still apply too: a `WebFetch` entry in `builtinToolPolicy`, each user's setting for Web Fetch, and Claude Code permission rules and hooks for `WebFetch`. Claude Code runs no hook under your tool's own name.